**Environment variables for `headersHelper`**

`CLAUDE_CODE_MCP_SERVER_NAME`, `CLAUDE_CODE_MCP_SERVER_URL`, and `CLAUDE_PLUGIN_ROOT` are environment variables that Claude Code sets when it executes a `headersHelper`, the command that generates headers for a Model Context Protocol (MCP) server. The first holds the MCP server's name and the second holds its URL. The third holds the plugin's root directory and is set only when a plugin provides the server. With these values, a single helper script can serve multiple MCP servers.